Tenants using a lease-explainer app keep asking how the assistant reached its reading of a renewal clause. The developer, working in Rust, first tried prompting for "show your work" and splitting the reply on a marker.

The Claude API offers extended thinking for this, where Claude's reasoning arrives in its own content blocks, apart from the answer. In the Rust SDK (the `anthropic` crate, in beta), the `thinking` setter on `MessageCreateParams` takes an adaptive config, and its display mode asks for summarized output:

```rust
use anthropic::types::messages::{
    MessageCreateParams, MessageParam, ThinkingConfigAdaptive, ThinkingDisplayMode,
};

let params = MessageCreateParams::new(
    "claude-opus-5-6",
    [MessageParam::user("Does clause 9 renew my lease automatically?")],
    16000,
)
.thinking(ThinkingConfigAdaptive::new().display(ThinkingDisplayMode::Summarized));
let message = client.messages().create(params).await?;
```

Both thinking types live in `anthropic::types::messages`. Models differ in which thinking settings they accept, so the developer confirms this configuration again before switching away from `claude-opus-5-6`.